Mei is building an internal dashboard that sorts her company's Claude usage analyses into company-wide runs and narrower ones. Her script checks several arrays for emptiness and guesses a category from the result.

One field states the category directly. In the Compliance API feed at `GET /v1/compliance/activities`, a `claude_insights_report_triggered` activity marks the start of a Smart Report, an aggregate analysis of the organization's usage. Its optional `scope_kind` says what the report's population was scoped to. The value is `"groups"` for directory groups, `"attribute"` for values of a directory attribute, `"whole_organization"`, or `"unspecified"`.

```python
kind = activity.get("scope_kind")
if kind is None:
    bucket = "no scope recorded"
else:
    bucket = kind
```

In this Python snippet, `activity` is one parsed item from the response's `data` array. The `None` branch is needed because `scope_kind` is not set on events recorded before the field existed.